**Combining two HubSpot records into one**

When two HubSpot CRM records need to be merged, the request names them in a body with the keys `primaryObjectId` and `objectIdToMerge`. The method is `POST`, and the object type, for example `companies`, goes in the URL. Anthropic's claude-tag-plugins repository records this operation in the hubspot plugin's hubspot-api skill as the `merge` endpoint, whose full path is `/crm/v3/objects/{type}/merge`.

```
POST /crm/v3/objects/companies/merge
```